**Q: Does Anthropic have anything short that explains what LLMs are actually good and bad at? I don't want a semester-long thing.**

Yes. Claude Academy offers a course called "AI capabilities and limitations", which runs about 3.5 hours and includes one quiz. Its aim is to give you an accurate mental model of what large language models can and cannot do. The topics are next-token prediction, knowledge, working memory, steerability and context limits. With that model in place, moments such as a polished summary followed by an invented citation stop looking random, and you have a basis for deciding whether to trust the next output or how to fix the last one.